**Step 1: Get GKE to serve both APIs**

Step 1 of the self-hosted Claude Managed Agents move to Agent Sandbox `v1beta1` makes GKE serve `v1alpha1` and `v1beta1` at once. A cluster earlier than 1.36.3-gke.1767000 is upgraded to that version or to a later 1.36 version. GKE can't return to 1.35 afterward, and 1.35 is what you need to roll back to self-hosted release 0.16.0 or earlier.